One Slack channel with two attached Claude Tag Bundles, each attached through its own Terraform resource, needs three `removed` blocks to leave Terraform intact: one for the channel and one per attachment, all with `destroy = false`. If an attachment's resource is destroyed instead, its Bundle is detached. In Anthropic's provider, which uses the beta Claude Tag API (Claude Enterprise organizations only), the attachment resource is `anthropic_beta_claude_tag_bundle_target`:

```hcl
removed {
  from = anthropic_beta_claude_tag_bundle_target.first

  lifecycle {
    destroy = false
  }
}

removed {
  from = anthropic_beta_claude_tag_bundle_target.second

  lifecycle {
    destroy = false
  }
}
```